Consider an agent that starts with one set of tools and swaps in others several turns later. If it runs on Claude Fable 5.2 or Claude Mythos 5.2 through Amazon Bedrock, that step rests on a capability that Anthropic's docs do not list for either model on Bedrock. The agent should be built so that it works without the capability, which goes by the name mid-conversation tool changes.